To show managers everything Claude has been told in a given Slack channel, a developer at a warehouse-automation vendor builds a report from that channel's settings. Managers complain that the shared safety guidance is missing from it.

The guidance lives in a Claude Tag Bundle, a setup attached to the channel. A Bundle's instructions never appear in a channel's or workspace's settings, even when you read what applies in a channel. The report has to take them from the Bundle object, `beta_claude_tag_bundle` on `beta/organization/claude_tag/bundles`, which holds the name, description, and instructions.

Comparing settings before and after won't reveal an attachment either, since neither attaching nor detaching a Bundle changes the channel's or workspace's settings. The Claude Tag API is in beta and available to Claude Enterprise organizations only.